**Dual-region and multi-region buckets and External Storage**

A Google Cloud Storage bucket in a dual-region or a multi-region isn't supported as External Storage, the Claude API's beta feature for registering a bucket in the organization's own cloud account. Only single regions qualify, and only those that the setup guide lists, with `us-east5` as one example. The field under this rule is `region` in a `provider_config` of `type: "gcp"`, sent to `POST /v1/organizations/external_storage` with `efs-2026-10-01` in the `anthropic-beta` header.